Vaults in Claude Managed Agents are how a cloud-hosted agent holds and reuses a user's OAuth tokens at runtime. A developer registers the tokens once and references the vault by ID at session creation. The platform then injects the right credentials into each Model Context Protocol (MCP) connection and refreshes them on the developer's behalf. Anthropic notes that this leaves no secret store to build and no tokens to pass around per call.